Before the fraud-detection skill in the anthropics/healthcare repository can screen a payer's claims, those claims have to be in the skill's canonical schema. The first step of `SKILL.md` may find no claims database, or a user may point Claude at raw claims data that has not been mapped. Either case sends Claude to the healthcare plugin's mapping guide for that skill, the file named `LOAD-CLAIMS.md`.